# Exercise: match each job to its kickoff

In Claude Managed Agents, a session (one run of an agent) begins with a kickoff event. There are two, `user.define_outcome` and `user.message`, and a session takes exactly one of them. Scheduled jobs use a third route, a deployment. Decide how each job starts, then check the answers.

1. Build a slide deck summarizing last quarter's sales.
2. Pair with a developer who steers the agent through a refactor in chat.
3. Go through open tickets and close the duplicates.
4. Answer product questions as teammates send them in.
5. Produce an inventory spreadsheet every Friday.
6. Build a dataset, using both an opening message and a rubric.

## Answers

1. **`user.define_outcome` with a rubric.** The deck is one deliverable, which makes an outcome the default. A rubric lists gradeable criteria, and the harness keeps iterating and grading until it passes.
2. **`user.message`.** Conversational sessions start this way.
3. **`user.message`.** The run changes records in an outside system and produces no artifact.
4. **`user.message`.** An agent that handles a stream of questions or requests doesn't get an outcome per answer.
5. **A deployment.** Skip the per-session kickoff and call `deployments.create()` with `schedule` and `initial_events`. Every time the schedule fires, the session is created autonomously.
6. **The premise is wrong.** The two events are never combined for a kickoff. A dataset is a single deliverable, so `user.define_outcome` plus the rubric is the pick.

Jobs 1 and 3 both have a clear end, yet they start differently: the first yields a checkable artifact, and the third edits an external system.